**Reading one connected Slack workspace and its settings**

An organization that wants to look at the Claude Tag settings of one particular Slack workspace sends a `GET` request to the Claude API, with the workspace's identifier at the end of the path:

```
GET /v1/organizations/claude_tag/slack_workspaces/{id}
```

What comes back is that one workspace along with its settings. This operation is in beta, and its name in the Claude API is Get Slack Workspace.